**Keeping the start of the rendered prompt stable**

If the beginning of the rendered prompt shifts when a tool is defined mid-conversation, the Claude Messages API can't reuse its prompt cache for that request. To prevent the shift when using by-value definitions (beta header `inline-tools-2026-09-15`), make sure `tools` holds an entry that is available from the first turn. This one qualifies, and so does a tool search tool:

```json
{
  "name": "get_weather",
  "description": "Get the current weather for a location.",
  "input_schema": {
    "type": "object",
    "properties": {
      "location": {"type": "string", "description": "City name"}
    },
    "required": ["location"]
  }
}
```

Since it lacks `defer_loading: true`, it is called a non-deferred tool.